**Q: I've worked through AI Fluency for Builders over a few weeks and my memory of the early parts is a bit fuzzy. What should I look over again before taking the final quiz?**

Review three areas, because the final quiz of the Claude Academy course AI Fluency for Builders revisits these:

- the 4D Framework and the builder's toolkit
- writing product requirements and acceptance tests with AI
- how to evaluate what AI produces

The quiz covers them in 8 questions and is listed at 6 minutes. Passing takes a score of 80% or higher, so go back to whichever of the three areas you remember least well before you start.